**Q: Why did `/background` ask me a question instead of just doing it?**

Most likely a sandboxed command was still running and would have lost its network access. Claude Code 2.1.353 (December 18, 2026) changed the `/background` command to ask first in that situation. The question depends on two things being true together: a command is running in the Claude Code sandbox, and going ahead with `/background` would cost that command its network access.

The prompt gives you a chance to decide before the access goes away. If the running command still needs the network, for example because it is partway through a download, you can hold off until it finishes.